**What a valid `allowed_domains` string looks like**

`allowed_domains` entries, like `blocked_domains` entries, are plain hostnames in Claude Managed Agents (beta header `managed-agents-2026-04-01`). Each one is a registrable domain name, such as `example.co.uk`, or a subdomain of one, such as `docs.example.com`. The permitted characters are ASCII letters, digits, hyphens, underscores and dots. A single `/` at the end is ignored. Non-ASCII characters are not accepted, so an internationalized domain name is entered in its `xn--` (Punycode) form. On `web_search` only, a path suffix may follow the hostname; `web_fetch` takes no path.